**Briefing: three checks on a shortlist in the Claude Commerce Agents shopping agent**

The `search-discovery` skill in Anthropic's `anthropics/commerce-agents` repository guides the shopping agent from a customer's described need to a shortlist and a recommendation. Three of its instructions concern facts about the items that the customer has to be told: what they cost together, whether they are in supply, and whether they suit the person receiving them.

**Combined price.** A statement that several options fit under a figure has to be preceded by adding their prices. As an illustration, three items at $20, $18 and $15 total $53, so they do not fit together under $50. When the sum is over, the agent is to give the sum. The instruction continues, "offer no chip for a bundle the sum rules out", which keeps the over-budget bundle from being offered as an option.

**Availability.** An item that the store cannot supply at the moment is shown as unavailable. A replacement may be offered, but the agent is told to introduce it as a stand-in.

**Suitability for a recipient.** This check applies when the purchase is for someone other than the customer. Product attributes carry practical details, and the skill names four: sizing, batteries, noise and the age marking. The agent is to surface them where they matter for this particular recipient. The age marking has its own rule. It is compared with the recipient's age, and a mismatch is handled in one of two ways. The item is left off the shortlist, or it appears with the mismatch stated.